The brief produced by the content-strategy skill in Anthropic's Small Business plugin is strategic output only. It covers three decisions: what to push, what to offer and what to hold. It contains no calendars and no assets, because those live in a separate skill named `social-content-engine`. This limit stayed in place when Shopify and Stripe were added as data sources behind the brief.